# Comparing the two artifact endpoints in the Claude Compliance API

The Artifacts resource of the Claude Compliance API consists of two endpoints. Both use the GET method, and both locate their target through the same path parameter, `artifact_version_id`, which is the identifier of one version of an artifact. They differ in what they send back.

| | Get artifact metadata | Download artifact content |
|---|---|---|
| Method | GET | GET |
| Path | `/v1/compliance/apps/artifacts/{artifact_version_id}` | `/v1/compliance/apps/artifacts/{artifact_version_id}/content` |
| Addressed by | Artifact version ID | Artifact version ID |
| Purpose | Returns metadata for an artifact version | Downloads the content of an artifact version for compliance purposes |
| Includes the artifact body | No | Yes |

The shorter path describes an artifact version and leaves out the content body. Its response is an `ArtifactRetrieveResponse` object, which is limited to metadata and has eight fields: `id`, `artifact_type`, `claude_chat_id`, `created_at`, `md5`, `size_bytes`, `title` and `version_id`. None of these fields holds the artifact's body.

The longer path is the shorter one with `/content` added to the end, and the API reference calls it the sibling endpoint. A caller that has read the metadata and wants the artifact body has to make a separate request to this second path.

Choosing between them depends on the information wanted. Details about a version, such as its title, type or size, come from the metadata endpoint. The artifact body itself comes from the `/content` endpoint. Obtaining both the description and the body of a version takes two GET requests with the same `artifact_version_id`.